**Can an admin disable the Feedback option in the Claude Console? And is that feedback under our CMEK key?**

No setting turns it off, and it isn't under your key. Claude Console feedback means the ratings and comments that members choose to send with the **Feedback** option. On Claude Platform, that data is encrypted with Anthropic's key even when you use customer-managed encryption keys (CMEK). Some other features that store data under Anthropic's key can be turned off in **Settings**, but feedback is not among them. Sending it is each member's choice, so let your members know that their ratings and comments fall outside your key.